Division written with "/", multiplication with "*" and exponents with "^" is what you can ask for when you prefer math in ordinary characters. It takes an explicit request, since Claude's latest models default to LaTeX for equations, mathematical expressions and technical explanations. Tell Claude to format the response in plain text only, to avoid LaTeX, MathJax and markup notation such as `\( \)`, `$` or `\frac{}{}`, and to write every math expression with standard text characters. That instruction replaces the LaTeX default with plain text.